**Comparison: Testimonials and Endorsements Versus Third-Party Ratings**

The SEC Compliance Checklist for Client-Facing Content, a reference for the compliance skill in Anthropic's Claude for Financial Advisors plugin, groups testimonials, endorsements and third-party ratings together but sets different requirements for them. The checklist reflects the rules as of July 2026. A promoter is the person giving a testimonial or endorsement.

| Question | Testimonials and endorsements | Third-party ratings |
| :-- | :-- | :-- |
| What is disclosed about who gave it? | Whether the promoter is a client/investor or not | The identity of the rating provider |
| What is disclosed about payment? | Whether cash or non-cash compensation is provided | Whether compensation was paid in connection with obtaining or using the rating |
| What else is disclosed? | Material conflicts of interest | The date and period of the rating |
| What is required beyond disclosure? | A written agreement with promoters compensated above the de minimis of $1,000 per 12 months, and a promoter who is not a "bad actor" under the disqualification provisions | A reasonable basis to believe the survey methodology was fair |

Promoter disclosures must be clear and prominent. For ratings, a fair methodology is one structured to make it equally easy to give favorable and unfavorable responses.

Compensation also matters earlier in the review, at the advertisement test under Rule 206(4)-1, the SEC Marketing Rule. Any compensated testimonial or endorsement, cash or non-cash, is an advertisement. The general route to that status is different: a direct or indirect communication that goes to more than one person and offers advisory services to prospective clients or private fund investors, or new or additional advisory services to current clients or private fund investors.